**Q: I keep seeing "tripwire test" in anthropic-sdk-python. What is that, and what behaviour does it check?**

It checks none. Most of the SDK is generated from the OpenAPI spec, but some hand-written code contains lists derived from generated types. As the repository's CLAUDE.md defines it, a tripwire test compares such a hand-written list with the generated type it was derived from, and it goes red when the spec changes one without the other.

The failure has to say what to update. The assertion message or a comment names the hand-written code to change, and the guide points to `test_tracks_tool_input_type_alias_is_up_to_date` as a test that does this.